# Timeline: when each object becomes usable in a Zoom Video SDK app for Windows

The singleton hierarchy guide in the Zoom plugin of Anthropic's knowledge-work-plugins repository ties several Zoom Video SDK calls to particular moments in an app's life. A call made too early returns `nullptr` or an error.

**1. Before initialization.** The root object, `IZoomVideoSDK` (here `sdk`), does not hand out helpers yet. Helpers are the objects that control the local user's own streams, and a getter such as `sdk->getVideoHelper()` returns `nullptr` at this stage.

**2. After `sdk->initialize(params)`.** The helper getters now return valid objects.

```cpp
sdk->initialize(params);
IZoomVideoSDKVideoHelper* helper = sdk->getVideoHelper();  // Valid
```

**3. Before the session is joined.** `sdk->getSessionInfo()` returns `nullptr`, so there is no session to ask for users.

**4. At `onSessionJoin`.** This callback is the signal to wait for. Inside it the app can fetch the `IZoomVideoSDKSession` and call `session->getMyself()` to get the local user.

**5. At `onUserJoin`.** A participant has arrived, but that person's video may not be ready. Calling `subscribeWithView` here can fail with error 2, so the guide marks it as the wrong place to subscribe.

**6. At `onUserVideoStatusChanged`.** The video subscription belongs in this callback.

**7. When a screen share ends.** The `onUserShareStatusChanged` callback passes a share action, `pShareAction`. Once its status is `ZoomVideoSDKShareStatus_Stop`, the app takes the canvas from `pShareAction->getShareCanvas()` and calls `unSubscribeWithView(shareHwnd)` on it, where `shareHwnd` is the handle of the window that was showing the share.